To learn whether DNS is behind a "Couldn't reach the MCP server" error in claude.ai, look up the server's hostname from the public side and confirm that all returned addresses are globally routable. A lookup made inside your network can mislead you if the name resolves differently there. Use a public DNS lookup service, or go to a machine outside your network and run `dig`:

```
dig +short your-server.example.com
```